Daniel, a freelance web developer, lets Claude Code change his source files freely. He is puzzled when it edits twenty components without a word and then asks permission before touching a file in `.vscode`.

He has met protected paths, a small set of paths that hold repository state and Claude's own configuration. Each Claude Code permission mode has its own rule for writes to them:

- `default` (Manual mode) and `acceptEdits`: prompted
- `auto`: routed to the classifier, the model that reviews actions in place of the user, which decides
- `dontAsk`: denied
- `bypassPermissions`: allowed

`plan` mode has its own conditional rule.

Daniel's session is in `acceptEdits`, so ordinary edits run and the `.vscode` write prompts. He can approve it at the prompt. Switching to `bypassPermissions` would allow it, but that mode is meant only for isolated containers and VMs.